Rule R7, "Within-level progressive scaffolding," in the English language arts reference of Anthropic's `k12-lesson-differentiation` skill sequences each tier's tasks with progressive cognitive demand instead of uniform difficulty. For below-level students it sets a fade pattern for embedded scaffolds: Task 1 has up to 2 (scaffolded), Task 2 has up to 1 (guided), Task 3 and later have 0 (independent), and the exit ticket has 0–1 (mastery check). The stated goal is a true fade, 2 → 1 → 0.